**Legacy usage and cost endpoints and Claude Enterprise**

`/v1/organizations/usage_report/messages` and `/v1/organizations/cost_report`, the legacy Usage and Cost API endpoints, are not available to Claude Enterprise organizations. An integration that called them with an Analytics API key moves to the Usage and Cost Analytics API (beta), with two differences. First, `workspace_id` and `api_key_id` are `null`. Second, usage totals can be higher: the legacy usage endpoint leaves out some Claude products, such as Cowork, text chats in Claude, and Claude Code in the terminal, and the Analytics API counts them.